Priya runs a small support desk, and a new agent project now sits in a folder on her laptop. Her question is simple: how does she start it? The project was built with `/new-sdk-app`, a command in the Agent SDK Development Plugin (agent-sdk-dev) of anthropics/claude-plugins-official that creates Claude Agent SDK applications.

Once setup is complete and verified, the command tells Claude to give the user next steps, covering how to set the API key and how to run the agent. The run command depends on the language. A TypeScript project starts with either of these:

```bash
npm start
```

```bash
node --loader ts-node/esm index.ts
```

A Python project starts with:

```bash
python main.py
```

Priya picked Python, so the guidance meant for her is an explanation of setting her API key, plus `python main.py`.